A legal operations manager at a mid-sized company keeps track of recurring work in a pile of spreadsheets. She wants something she can click through and update, made for the kind of work her lawyers do, and she wonders whether Claude offers anything ready-made.

Anthropic's changelog on claude.com announced that Claude for Legal got a gallery of artifacts. In this gallery, an artifact is an interactive tool, such as a tracker or a dashboard, and each one is aimed at a specific legal task. That fits her need for a working tool tied to a defined job. She can browse the Claude for Legal gallery, look for the artifact matching the task she has in mind, and adapt it using her own data and connectors.